**Code with Claude: what the event series is and who it serves**

Code with Claude is a series of developer events hosted by Anthropic. Each event fills one day and combines three kinds of activity: hands-on workshops, live demos of new capabilities, and conversations with the teams behind Claude. Anthropic scheduled one of these events, Code with Claude Tokyo, for 10 June 2026 in Tokyo.

The intended audience is technical. Anthropic describes Code with Claude as designed for software developers, engineers, and technical leaders who are building with AI. Prior experience with Claude is not assumed. Anthropic says that sessions are tailored to the attendee's level, so a person who is just getting started with Claude and an experienced builder can each find sessions that suit them.

For Tokyo, the event page grouped the content into three topic areas: Research, Claude Platform and Claude Code. Research is the area concerned with the models themselves. The event page described it as "What today's models can do and where they're headed, from the Anthropic researchers and engineers building them." That description has two parts, present capability and future direction, and it names Anthropic's own researchers and engineers as the people presenting. The other two areas, Claude Platform and Claude Code, concern how teams build with and run those products.